**Could you show a before and after of one Claude instruction, with and without a reason attached?**

Less effective:

```text
NEVER use ellipses
```

More effective:

```text
Your response will be read aloud by a text-to-speech engine, so never use ellipses since the text-to-speech engine will not know how to pronounce them.
```

Both versions ban the same punctuation. The capitalized one states only the rule, while the longer one also tells Claude where the output is going and why ellipses cause trouble there. That motivation gives Claude more information about your goals, and Claude can generalize from the explanation to deliver more targeted responses. The principle applies to current Claude models, including Claude 4.6 and later and Claude Haiku 4.5.